Product managers at an aquarium-supplies shop have a wish list for their fish-care assistant. The developer knows that the service reaches Claude through Amazon Bedrock's `bedrock-runtime`, and he needs to tell them which wishes are possible before promising dates. He also has to decide whether calls should be tied to one region.

The client for this route is `AnthropicBedrock`, and it can use either global or regional endpoints. Some features are not supported on `bedrock-runtime`, so each wish has to be checked first.

Both answers are at `https://platform.claude.com/docs/en/build-with-claude/claude-on-amazon-bedrock-legacy.md`, which lists the unsupported features, describes the two endpoint types, gives the model IDs and shows the client in each SDK language. He compares the wish list with the unsupported features and flags any overlap. Claude in Amazon Bedrock, with `AnthropicBedrockMantle`, is a different route whose feature availability is documented separately.